# The `BetaUsage` object in the Claude beta Messages API

The Claude beta Messages API describes what a request consumed in an object named `BetaUsage`. It has twelve fields: `cache_creation`, `cache_creation_input_tokens`, `cache_read_input_tokens`, `fallback_credit`, `inference_geo`, `input_tokens`, `iterations`, `output_tokens`, `output_tokens_details`, `server_tool_use`, `service_tier` and `speed`. Two of them, `input_tokens` and `output_tokens`, are plain numbers that can never be null. Each of the other ten is typed as a value or null.

Three fields deal with caching. The count of input tokens used to create the cache entry appears in `cache_creation_input_tokens`, and the count of input tokens read from the cache appears in `cache_read_input_tokens`. The third, `cache_creation`, is either a `BetaCacheCreation` object or null, and it splits cached tokens by TTL (time to live).

Another group records how and where the request ran. `service_tier` names the tier that the request used and takes the value `"standard"`, `"priority"`, `"batch"` or null. `speed` names the inference speed mode, which is `"standard"`, `"fast"` or null. The string `"standard"` is valid in both fields, but it refers to a tier in one and to a speed mode in the other. `inference_geo`, a string or null, holds the geographic region where inference was performed for the request.

Server tool activity has its own field. `server_tool_use` is a `BetaServerToolUsage` object or null, and it gives the number of server tool requests.